Public leaderboards tell Ingrid little about how a search agent handles maritime logistics. She has 200 questions with answers vetted by colleagues and expects to write an evaluation framework from scratch.

The Claude Cookbook's agentic search harness (Python SDK, Messages API, `claude-sonnet-5-5`) ports to a custom deep-research benchmark. It needs three things from her:

- A dataset of `[{problem, answer, answer_type}]` rows, holding the question, the gold answer and the answer's type.
- A few config lines.
- A grader function.

The agent loop, the notebook's `sample()` function, doesn't change. The notebook's `utils.agentic_search` module offers two graders as examples: `grade_response` computes precision, recall and F1 for set-valued answers, and `grade_browsecomp` gives an A/B/C verdict for single answers. Ingrid should grade only the final `<result>` tag, which `extract_result_tag()` pulls out, and hold the grader model fixed; the notebook uses `claude-opus-4-6`.